**Knowing who queued a session before a runner exists**

Before a queued Claude Code session has any runner, the orchestrator of a self-hosted environment (public beta for Team and Enterprise plans) can already see who created it. The identity arrives as ordinary environment variables, among them `CLAUDE_RUNNER_ACCOUNT_ID` and `CLAUDE_RUNNER_ACCOUNT_EMAIL`, and no verification of the signed session token stands behind them. The orchestrator-side hook that is handed these variables at this early stage is `spawn-runner`.